**Does a breaking change or a new stage give an MCP extension a new identifier?**

SEP-2133 once demanded a fresh identifier for each breaking change, but that rule has been replaced. An extension now carries the identifier it received at creation through its stage changes, such as Experimental to Beta. To learn which revision of the extension goes with which protocol revision, an implementer reads the extension specification, which is required (MUST) to state this for each of its revisions. The replacement was made by SEP-3392, the Model Context Protocol Process SEP created on 2026-09-25.